The xTiles plugin for Claude has eight tools for finding and reading xTiles content. Its Claude marketplace listing names them:

```
xtiles_list_projects
xtiles_search_projects
xtiles_get_project_content
xtiles_get_view_content
xtiles_get_view_content_with_project
xtiles_get_collection_content
xtiles_get_planner_content
xtiles_get_page_layout
```

The first two locate projects by listing or searching. The other six begin with `xtiles_get_` and refer to a project, a view, a view with its project, a collection, a planner and a page layout.